Oluwaseun maintains a mobile banking app's repository, with `main` under a branch protection rule and the release branches under a ruleset. He is about to switch off the Claude check that gates merges, and he wants developers to keep merging afterward.

The check belongs to Claude Approvals, which reports who still has to approve a GitHub pull request. Before turning Approvals off, he has to stop requiring its check. In GitHub, he removes **Claude Approvals** from the required checks of each branch protection rule and each ruleset, so in his case both the rule on `main` and the release ruleset need the edit.

This is step two of four. It follows turning on stale-approval dismissal where GitHub requires approvals, and it precedes turning Approvals off and dismissing Claude's approving reviews on open pull requests.